`thinking` has no matching parameter in the OpenAI SDK, so the Claude API's OpenAI SDK compatibility layer receives it as an extra field in the request body. In Python, that field is passed through `extra_body`. The example enables thinking on Claude Sonnet 4.6 with a budget of 2,000 tokens.

```python
import os

from openai import OpenAI

client = OpenAI(
    api_key=os.environ.get("ANTHROPIC_API_KEY"),
    base_url="https://api.anthropic.com/v1/",
)

response = client.chat.completions.create(
    model="claude-sonnet-4-6",
    messages=[{"role": "user", "content": "Who are you?"}],
    extra_body={"thinking": {"type": "enabled", "budget_tokens": 2000}},
)
```